The PowerPoint XML Reference of the pitch-deck skill in anthropics/financial-services rules out text-based "tables", meaning tabular data laid out with pipes or tabs in place of a table object. It states: "There is no acceptable use case for pipe/tab-separated tabular data in a pitch deck." The reference gives three reasons. The recipient cannot edit such tables, they misalign when fonts change, and they signal amateur work.